A conference organizer's event is over, and the developer wants to retire the Slack channel where Claude helped staff. She plans a single pull request that deletes the Terraform block and expects one pipeline run to finish the job.

She needs two. The `anthropic_beta_claude_tag_slack_channel` resource in Anthropic's Terraform provider has deletion protection, so removing a channel from Claude Tag (whose API is in beta, for Claude Enterprise organizations only) takes two applies.

1. With the block still present, set `deletion_protection = false` outside `settings`. Usually also set `enabled = false` inside `settings`, because the API usually refuses a removal while Claude is on. Under a restricted compliance configuration, leave `enabled` unchanged. Run `terraform apply`.
2. Check the channel in claude.ai, export any transcripts to keep, delete the resource block, and run `terraform apply` again.

The second apply destroys the resource, which can't be undone.